# What the sensitivity label list leaves unblocked inside Microsoft 365

Claude Desktop's local Microsoft 365 connector can carry a block list of Microsoft Purview sensitivity labels, set in the `sensitivityLabels` field of its `managedMcpServers` entry. With the list in place, Claude is restricted from reaching files that carry those labels, even files the signed-in user can normally open. Files are checked starting with Claude Desktop 2.37337.1 and email starting with 5.1231.0. Coverage is partial across both files and surfaces, so the list should not replace an organization's own access controls.

**File types.** The connector checks Word, Excel, PowerPoint, PDF, and MP4 files in SharePoint and OneDrive. Other types, such as text files, images, and archives, aren't blocked. That holds whether they are stored in SharePoint or OneDrive or attached to an email that isn't itself blocked.

**Content that is neither a file nor mail.** Teams messages, SharePoint site pages, SharePoint list items, meeting transcripts, and calendar events fall outside the list. An invitation can be blocked as an email while the calendar event it belongs to stays unblocked.

**Names.** Blocking doesn't hide what an item is called. Listings still show Claude the names of files and attachments. OneNote notebook and section names remain visible, although setting a list blocks all OneNote items. Search results still include file names and email headers, such as the subject and sender.

**Folders.** Moving, copying, or deleting a folder doesn't trigger a check of the files inside it. A labeled file that Claude can't read directly is therefore not checked when Claude acts on the folder that contains it.